The dynamic subscription API is what a client SDK provides under SEP-3415 (MCP Events Extension, non-normative client SDK guidance, created 2026-10-05). It lets a client subscribe to events chosen while the program runs. The API is dynamic because event names and arguments are not known at code time. They are discovered at runtime through `events/list`, the method by which a server lists its event types, and the LLM typically drives that discovery.